**Server-managed settings when the API is unavailable**

Server-managed settings are fetched by Claude Code from `api.anthropic.com` and cached locally. If the API is unavailable, unexpired cached settings apply, with some exceptions. If the cache is expired or missing, a session on a saved Team or Enterprise claude.ai login usually can't start, and a session that does start can run without server-managed settings until a fetch succeeds. With `forceRemoteSettingsRefresh: true` or a Claude apps gateway sign-in, the CLI exits at startup even with a cached copy, except for `claude auth` subcommands.